**Q: I've been treating "alias" and "pinned snapshot" as two names for whatever string goes in a Claude request. Is there somewhere I can check that?**

Yes, and check before you assume they're interchangeable. Claude Platform describes model IDs, aliases and pinned snapshots, and how each one works, under "Model IDs and versioning" at https://platform.claude.com/docs/en/about-claude/models/model-ids-and-versions. For a concrete model ID to keep in mind while reading, take Claude Opus 5.6. It is `claude-opus-5-6` on the Claude API, Microsoft Foundry, Claude Platform on AWS, and Claude Models on Google Cloud (both Google managed and Anthropic managed). On Amazon Bedrock (bedrock-runtime) it is `global.anthropic.claude-opus-5-6`, so the ID for one model can differ by platform.